An indie app maker flipped on **Access all my projects** in Claude Duet's settings for a week, then flipped it off. Claude in his Android project can still read his side-experiment project, even though that project's access setting looked off when he flipped the switch.

This is how the switch works with Claude Code Projects (public beta). Turning it on lets Claude in his projects access his other projects. That includes projects whose **Let Claude access this project from elsewhere** setting shows as off because he never changed it, or because he turned off access to them in Claude Duet. Turning the switch off later does not undo this: the projects it opened stay open.

The per-project setting is in each project's **Project settings > General**, at claude.ai/code or in the desktop app. Cross-project access is available on Pro, Max, and Ultra plans.